**JSON output format and Inference hooks: streaming of strict calls**

A JSON output format and Inference hooks each influence how a strict tool call (`strict: true`) is streamed by the Claude API. In a request that uses a JSON output format, the whole call arrives at the end. The same is true in a request that Inference hooks govern. These are examples of end-of-call delivery and not a complete list. Strict input can also stream one parameter at a time, so handlers should cope with both patterns.